**Q: Zoom Video SDK on Windows, Canvas API. Which callback does what for video subscriptions?**

The Windows Canvas API example in the Zoom plugin for Claude (in Anthropic's knowledge-work-plugins repository) assigns one action to each of three callbacks. The Canvas API is the part of the Zoom Video SDK that renders video directly to your window.

- `onSessionJoin` is where the app subscribes to self video, meaning the local user's own video.
- `onUserVideoStatusChanged` is where it subscribes to a remote user's video, and only when that video is on.
- `onUserLeave` is where it unsubscribes and cleans up.

`onUserJoin` has no place in this flow. The example marks subscribing there as wrong, because a user's video may not be ready yet at the moment that user joins.